Domain knowledge on portfolio analytics and scenario analysis sits in the `fixed-income-portfolio` skill of the partner-built LSEG Financial Analytics Plugin. The data side of a bond portfolio review comes from elsewhere, namely tools for LSEG bond pricing, YieldBook analytics and yield curves. The command that calls those tools and points to that skill is `/review-fi-portfolio`, which Anthropic hosts in its GitHub repository anthropics/financial-services.